# Worked example: from a quick review chain to a resumable script

A developer wants Claude Code to review a repository from the shell, using `claude -p`, which runs a prompt non-interactively.

**Stage 1: one conversation, typed by hand.** She opens with a broad request and then steers it. Each later call adds `--continue` so that it extends the latest conversation:

```bash
claude -p "Review this codebase for performance issues"
claude -p "Now focus on the database queries" --continue
claude -p "Generate a summary of all issues found" --continue
```

Three commands form one conversation: the review, a closer look at the queries, and a summary.

**Stage 2: a script that runs among other work.** Later she automates reviews, and other `claude -p` calls may happen between the first prompt and the follow-up. She switches to capturing the session ID, which identifies one conversation. The first line requests JSON output and uses `jq` to pull out the ID, and the second line resumes with it:

```bash
session_id=$(claude -p "Start a review" --output-format json | jq -r '.session_id')
claude -p "Continue that review" --resume "$session_id"
```

**Stage 3: controlling compaction.** As the follow-ups accumulate, she considers when the session will compact. So far she has relied on the default auto-compact window, `auto`, whose size Anthropic tunes for each model. She prefers a window of her own choosing, so she sets the auto-compact window in her Claude Code settings. That is the way to opt out of `auto`, for `claude -p` runs and for Agent SDK sessions alike.